**GovCloud support for continuing paused turns?**

*One of our deployments runs Claude on Amazon Bedrock in AWS GovCloud, and another is on Microsoft Foundry. Can both use Resumable Messages?*

Only the Foundry one. Resumable Messages, which continue a long response with a resumption token, aren't available on Amazon Bedrock in AWS GovCloud. Outside GovCloud, Amazon Bedrock has the feature in beta, and on Amazon Bedrock (bedrock-runtime) it works through InvokeModel only, not Converse. The feature is also in beta on Microsoft Foundry, the Claude API, Claude Platform on AWS, and Claude Models on Google Cloud in both the Anthropic managed and Google managed forms.